**In MCP 2026-07-28, how does a sampling request actually get from server to client in the middle of a tool call, and how does the answer get back?**

It takes two `tools/call` requests. The Model Context Protocol client first sends `tools/call` with id 1. A server that needs more information replies with an `InputRequiredResult`, which carries a `sampling/createMessage` request (the server's ask for an LLM generation) containing messages plus tools. The client obtains the generation from the LLM, then replays the request as a new `tools/call` with id 2, which returns the approved response to the server.

That same protocol version, `2026-07-28`, deprecates sampling. New implementations SHOULD NOT adopt it, and existing ones SHOULD migrate to integrating directly with LLM provider APIs.